The Paybooc plugin for Claude provides a single tool, and its name is `paybooc_search_shopping_cashback`. No other tool appears under the Tools heading of the plugin's entry in the Claude marketplace on claude.com. The plugin as a whole supplies Paybooc Shopping Rewards links and reward rates for partner online stores.